A freelance developer named Tobias builds internal tools for two clients. He wrote a small dashboard for the first client that shows who belongs to each access group in their Anthropic organization, and the second client has asked for the same thing. Before quoting the work, he needs to know whether his code will carry over.

The answer depends on the client's plan. His dashboard calls the RBAC Groups API, through requests such as `GET /v1/organizations/rbac_groups/{rbac_group_id}/members`, which lists the members of an RBAC Group. The RBAC Groups API is limited to Claude Enterprise organizations. The first client is a Claude Enterprise organization, so the API is available to it. If the second client is not one, the RBAC Groups API is unavailable to them, and Tobias should confirm their plan before he promises a port of the dashboard.